A kayak-tour operator sends guides a morning briefing written by Claude, and the TypeScript service behind it is moving to Claude in Amazon Bedrock. The team wants calls signed with its AWS access keys, so the developer aimed the usual `Anthropic` client at the Bedrock URL and began drafting a helper to compute signatures.

That helper is unnecessary. Against the `bedrock-mantle` endpoint, the standard `Anthropic` client authenticates with a bearer token and nothing else. SigV4, the AWS request-signing scheme, requires the SDK's dedicated client, `AnthropicBedrockMantle`, which has that name in both TypeScript and Python.

```bash
npm install @anthropic-ai/bedrock-sdk
```

```typescript
import { AnthropicBedrockMantle } from "@anthropic-ai/bedrock-sdk";

const client = new AnthropicBedrockMantle({
  awsRegion: "us-east-1"
});
```

With no credentials passed in, this client prefers `AWS_BEARER_TOKEN_BEDROCK` when that variable is set. Otherwise it uses its AWS credential chain, which includes `AWS_ACCESS_KEY_ID`, `AWS_SECRET_ACCESS_KEY` and `AWS_SESSION_TOKEN`.